`sec-default`, the security mod that ships in Claude Code, hooks a wide set of engine events. They include `classic.*` and `settings.*`; the prompt events `prompt.section`, `prompt.context`, `prompt.attachment`, `prompt.compose` and `prompt.submit`; the tool events `tool.describe`, `tool.offer`, `tool.register`, `tool.list`, `tool.call`, `tool.run`, `tool.check` and `tool.judge`; and the agent events `agent.offer`, `agent.spawn`, `agent.report` and `agent.call`. It also hooks `fs.write`, `fs.stat`, `fs.list`, `process.run`, `process.spawn`, `env.get`, `env.set`, the `vcs` events, `wasm.compile`, `telemetry.log` and `plugin.register`.